Helen works in central IT at a group with several subsidiaries, each with its own linked Claude Enterprise organization. She has been asking every subsidiary's administrator to email a list of their Plugin collections.

List Plugin Marketplaces (`GET /v1/organizations/plugin_marketplaces`) in the Claude API's Plugins API lets her read them herself, given the right key. With a `read:org_audit` or `read:compliance_org_data` key created for all of the parent organization's linked organizations, the `organization_id` query parameter selects a child organization to read instead of the organization the key was created in. The value is the child's UUID or its `org_`-prefixed ID.

A value that is neither form returns a 400. An organization that is not a child of the key's parent returns a 404, as does one where the Plugins API is unavailable, such as one with HIPAA readiness enabled. The `read:compliance_org_data` scope works only while the Compliance API is enabled.